A subtitle cleanup utility started inspecting status codes, and its author assumed the price was parsing Claude's JSON body manually. That parser isn't needed. In the Anthropic C# SDK, `WithRawResponse` is the prefix that exposes headers, status code and raw body, and a non-streaming response obtained this way can still become a typed C# object. Await `Deserialize()` on it: after `client.WithRawResponse.Messages.Create`, the result is a `Message`. One request therefore supplies both the HTTP details and the usual object. `Deserialize()` is for non-streaming responses; raw streaming responses use `Enumerate()`.

```csharp
using System;
using Anthropic;
using Anthropic.Models.Messages;

AnthropicClient client = new();

MessageCreateParams parameters = new()
{
    MaxTokens = 1024,
    Messages = [new UserMessageParam { Content = "Fix the punctuation: wait where are we" }],
    Model = Model.ClaudeOpus5_6,
};

var response = await client.WithRawResponse.Messages.Create(parameters);
Console.WriteLine(response.StatusCode);
Message deserialized = await response.Deserialize();
Console.WriteLine(deserialized);
```